Zero data retention (ZDR) eligibility does not extend to Claude Managed Agents, a beta feature on the Claude API and Claude Platform on AWS. One exception applies: self-hosted Managed Agents under Legacy ZDR. A Managed Agents session is a stateful resource, and the transcript of a session stays stored until you delete it.